`cma-dispatcher.cma.svc` is the common name on the certificate that the self-hosted Claude Managed Agents dispatcher serves and the sandboxes trust. It uses an EC P-384 key and lasts 825 days:

```bash
(umask 077 && openssl req -x509 -newkey ec -pkeyopt ec_paramgen_curve:P-384 -pkeyopt ec_param_enc:named_curve -nodes -days 825 \
  -subj "/CN=cma-dispatcher.cma.svc" \
  -addext "subjectAltName=DNS:cma-dispatcher.cma.svc,DNS:cma-dispatcher.cma.svc.cluster.local" \
  -keyout tls.key -out tls.crt)
```

In the Kubernetes namespace `cma`, it goes into the TLS Secret `cma-dispatcher-tls` and, as `ca.crt`, into the ConfigMap `cma-dispatcher-ca`. The local `tls.key` is then removed.